Two similar names tripped up a developer at a translation agency. The agent uploads finished documents to client portals, and he wanted to switch off some actions, set `cache_control` on the tool entry, and limit which folders uploads come from.

Each goal has its own constructor option in the browser and computer toolsets, which are in beta in the Python and TypeScript SDKs:

- `configs` decides which members, the toolset's individual tools, are enabled.
- `tool_configs` (TypeScript: `toolConfigs`) sets fields for the toolset's entry in `tools`, and `cache_control` belongs here.
- `file_policy` (TypeScript: `filePolicy`) sets upload roots and download path exposure. Only the browser class accepts it.

The options mean the same thing in both SDKs. He has to pass all three when creating the browser instance, since none can be changed after construction.